Inside a city transit agency's network sit two Git servers, and both of their names point to private addresses. The fare system team manages the DNS records for the first. An outside contractor manages them for the second. The team wants self-hosted Claude Managed Agents to clone from both, and the setup depends on who controls the DNS records.

For the first server, the team lists the hostname in `git.allowed_hostnames` as usual and also adds it to `git.private_hostnames`, written without a port.

The second server is handled by address, because someone else controls its records. The team puts the host's IP address in `git.allowed_hostnames` and uses that IP address in repository URLs too. Once the settings file is edited, the team applies the change.